**Anomalous zeros**

Anomalous zeros are eval scores of 0 whose circumstances look abnormal. One example is an attempt that completed with score 0 at a wall-clock time and request count far below the task's normal floor. When hill-climbing a Claude-powered app, such results may be scrubbed (removed from the figures) under two conditions. The rule for removing them is pre-registered, meaning decided before any scores exist. And the report shows the raw results alongside the scrubbed ones.